`messages`, the conversation history in an async tools loop on the Claude Messages API, receives Claude's response only under certain conditions. An empty response is never appended. One with tool calls is appended after the hold (the time a `wait` call stays unanswered), so an error during the hold leaves no call without an answer. Unexpected stop reasons are excluded, and Anthropic's Python loop ends on them:

```python
if response.stop_reason not in ("tool_use", "end_turn"):
    print(f"Claude stopped early: {response.stop_reason}")
    return
```

An example is `max_tokens`, which can cut a tool call short.